"Report this invitation" is an option in the email that invites you to a Claude artifact, meant for invitations you didn't expect. On the invitation page, the equivalent reads "Didn't expect this? Report this invitation." Reporting declines the invitation, and the sender isn't notified. From then on, that person can't invite you by email again. Artifact email invitations are in beta on Pro, Max, Ultra, Team, and Enterprise plans.